A grant-writing assistant for small nonprofits works on an application over a dozen sittings. It forgets which sections are finished, repeats a phrasing the director already rejected, and relearns each funder's preferences from nothing.

Those three problems line up with the use cases of the Claude API memory tool, which lets Claude keep files that persist between conversations:

- **Project context across agent sessions:** a file can record which sections are drafted and what remains.
- **Lessons from past interactions, decisions, and feedback:** the director's rejection can be written down and applied to new tasks.
- **A knowledge base built over time:** notes about funders can grow with each application.

The developer adds `{"type": "memory_20250818", "name": "memory"}` to the request's `tools` on any Claude 4 or later model and implements a client-side handler, since the application itself runs the file operations and stores the files.